**Reporting from what was actually sent**

A view of the period's commercial performance should read from what was really sent to the customer rather than from a separate summary of it. Anthropic's Claude for Manufacturing plugin does this by having one page point to the intake record and the quote by reference. The user decides where the resulting artifact goes, no system is written to, and margin is left off the version meant for customers. The `quote-build` skill names this output the Sales command-center page, the step that closes its Chain 1 sequence.